**Sonnet aside, how do the current Claude models stack up on price and defaults?**

Claude Fable 5.2, Claude Opus 5.6 and Claude Haiku 5.5 share a 1M-token context window and 128K max output on the synchronous Messages API. They part ways here:

| Model | Input / output per million tokens | Thinking | Default `effort` | Reliable knowledge cutoff |
| :---- | :---- | :---- | :---- | :---- |
| Claude Fable 5.2 | $8 / $40 | Adaptive, always on | `high` | Jun 2026 |
| Claude Opus 5.6 | $4 / $20 | Adaptive, always on | `medium` | Oct 2026 |
| Claude Haiku 5.5 | From $0.10 / $0.50 | Adaptive | `medium` | Jun 2026 |

Adaptive thinking means the model decides how much to think, steered by `effort`. The defaults shown are for the Claude API.